OpenTelemetry tracing of API spans (destinations) has a conditional status on Claude Models on Google Cloud (Anthropic managed): count on it only if the API tracing docs page names this platform. A second feature, thinking block-binding controls (`thinking.block_binding` with `input_transformations`), is unconfirmed there, meaning it was not verified as working or as failing. Neither one should be assumed just because the first-party Claude API is the platform's usual baseline.